Before setting up credentials for Claude, identify the route your requests take. If they go through a cloud platform, that platform's own authentication steps are the ones to follow. If they go to the Claude API, one way to authenticate is a secret generated on the API keys page of the Claude Console, called a Developer API key. The Console's key creation steps serve only this second route.